**Q:** We have **Chat and Cowork unified** on and Anthropic enabled memory migration for our Claude Enterprise move. Could a migrated project jump to someone's Claude account before its old memory is copied?

**A:** Claude Desktop can start moving migrated projects to the user's Claude account soon after they first open Claude Enterprise. If the user's memory setting in Claude Enterprise is on when a project moves, Claude Desktop 6.6395.0 or later first waits, for up to 30 days, until the memory copy has run. The project's memory, copied notes included, then goes to the account with the project, except in a HIPAA-ready organization. Earlier releases can move a project before Claude copies its memory, and then that memory isn't copied, so update every computer to 6.6395.0 or later.